# Exercise: which changes reach a Claude conversation that is already running?

An agent on the Claude API replays `thinking` blocks, which stay valid under the prefix check only while the conversation before them is unchanged. For each change, decide what running conversations receive.

**1. A clearer description for the search tool.**
They receive nothing. Editing `tools` or `system` in a release is a change in those conversations, so the new text goes to new conversations.

**2. The patch that makes the harness append-only also rebuilds `system`.**
The answer is the same. The fix can itself be a change, so running conversations keep what they had.

**3. A conversation has been sent `system` versions A and then B. The team prefers A.**
It keeps B, the version in its last successful request. Its newest thinking came after B, and going back to A makes that thinking invalid.

**4. A file-deleting tool is withdrawn as unsafe.**
This one cannot wait for new conversations. Running ones get an appended `tool_removal` block.

**5. An instruction is tightened for safety.**
It reaches them too, as an appended system message.

**6. Injected text is found inside a tool definition.**
Appending is not enough, because the text would still be sent. A secret, injected text or personal data that must be deleted comes out of `system` and `tools` in running conversations as well, and all of their thinking blocks are deleted. Each block can repeat the text, and its contents cannot be read or edited. Setting `prefix_mismatch_behavior` to `"drop_block"` does not replace the deletion, since it leaves those blocks in the stored history.